**Q: First time adding a Swift dependency. What goes where so my project can use Claude for Foundation Models?**

Three steps get the beta package (Xcode 27 beta, OS 27 betas) into your project. First, declare it in `Package.swift`:

```swift
dependencies: [
  .package(url: "https://github.com/anthropics/ClaudeForFoundationModels.git", from: "0.1.0")
]
```

If you prefer Xcode's menus, choose **File** > **Add Package Dependencies…** and enter the repository URL instead. Second, list `ClaudeForFoundationModels` among your target's dependencies. Third, import two modules in your Swift files, Apple's framework and the Claude package:

```swift
import FoundationModels
import ClaudeForFoundationModels
```